Two separate errors need checking on every pass when Go code collects tools from an MCP (Model Context Protocol) server for the Claude API's beta tool runner, the SDK helper that automates tool use loops. The first arrives alongside each tool as the session is iterated, and the second comes back from turning that tool into a runner tool. In code, the two calls are `session.Tools(ctx, nil)` and `mcp.NewBetaTool(mcpTool, session)`, the latter from `github.com/anthropics/anthropic-sdk-go/v2/mcp`.

```go
var tools []anthropic.BetaTool
for mcpTool, err := range session.Tools(ctx, nil) {
    if err != nil { log.Fatal(err) } // iterator error
    tool, err := mcp.NewBetaTool(mcpTool, session)
    if err != nil { log.Fatal(err) } // conversion error
    tools = append(tools, tool)
}
```